A developer at a travel-booking company was tidying old network rules for Claude in Slack. He deleted a rule that permitted reads from a supplier's host, expecting Claude to lose access. Claude could then send `POST` requests there, which had been refused before.

This is a known effect of deleting domain entries through the Claude Tag API, a beta available to Claude Enterprise organizations only. A domain entry allows or blocks Claude's requests to named hosts, and removing either kind can give Claude more access. The environment, the sandbox that Claude works in, might permit requests that the entry had been stopping.

For a block entry, deletion removes the refusal. An allow entry restricts too: by default it permits only `GET`, `HEAD`, and `OPTIONS`, and unmatched requests to its host are refused. Check what the environment permits before deleting an entry of either kind.